**Which Team Received a How-To Question About Excel Exports**

A customer, Mike, needed every piece of his project data in Excel and could not work out from the docs whether a bulk export was possible. Four support teams were available to take his message: billing, technical, account and product. The classifier picked technical. That outcome was recorded for ticket 3 of the customer support routing example in Anthropic's Claude Cookbook, in the notebook titled "Basic workflows" (December 19, 2024). Routing there means selecting a specialized LLM path from the characteristics of the input, and the implementation is illustrative rather than ready for production.